**Auto mode switched to its built-in safety check for this session** is the message Claude Desktop shows on an LLM gateway deployment when Claude Code's temporary built-in safety check takes over from the model provider's review of Claude's actions. Its form depends on the session. In a Code session on the device, it is a card, and the turn waits until the user selects **Continue**. In a task, a scheduled task in Code, or a Code session on an SSH host, the same words appear as a notice, and the turn keeps going.